`sandbox.idleTimeout`, a setting of the `cma-sandboxes` Helm chart for self-hosted Claude Managed Agents sandboxes on Kubernetes, decides when a sandbox's worker stops after its session goes idle. The default is 30 minutes. Stopping the worker suspends the sandbox but does not free its storage: the `/workspace` volume survives and is deleted only together with the sandbox. That deletion happens when the session ends, or when the dispatcher (the chart's pod that holds the environment key) removes the sandbox after `dispatcher.retentionDays` idle days. The default of 0 turns that removal off.